**Allow rules can't override deny or ask rules**

An allow rule in Claude Code lets a tool run without manual approval, but it can't carve an exception out of a deny rule. Take this pair:

```
deny:  Bash(aws *)
allow: Bash(aws s3 ls)
```

The labels only mark each rule's kind. The broad deny rule blocks every matching call, so `aws s3 ls` is blocked despite the narrower allow rule. Ask rules, which prompt for confirmation, take precedence in the same way: a matching one prompts even when a more specific allow rule covers the call.